**An offboarding checklist item that is easy to miss**

When an employee leaves, it's tempting to assume that every credential they generated stops working. One credential that doesn't is the key used to read and change Claude's Slack channel settings through the Claude Tag API (beta, limited to Claude Enterprise organizations). Anything holding it can still make calls, because ownership sits with the organization and not the individual. That credential is the Enterprise Admin API key.